Diego changed three files in a large mobile app, then asked for a review. The feedback that came back wandered through old modules he never touched and barely discussed his own work.

The README for the PR Review Toolkit (`pr-review-toolkit`), an Anthropic plugin of six pull request review agents, covers the problem of an agent reviewing too much or the wrong files. Its fix is to narrow the scope in the request. Diego can specify which files to focus on, he can reference the PR number or the branch, or he can mention "recent changes" or "git diff".

One of the README's example requests for the code-reviewer agent already uses such wording:

```
"Review my recent changes"
```

This matches the README's tip to focus on changed code and not the entire codebase.